Raising effort from `high` to `xhigh` or `max` can break a Claude Messages API request that worked a moment ago. On Claude Haiku 5.5 and Claude Opus 5, this happens when the request also turns thinking off with `{"type": "disabled"}`, a value these models honor only at `low`, `medium` and `high` effort. One fix is to bring effort back down. The other is to drop the `thinking` field and get the default adaptive thinking. Switching to a token budget with `"enabled"` is not an option, since both models return a 400 error for it.